Once the tool call test succeeds on an MCP tunnel in Claude Enterprise that now uses the certificate authority (CA) that setup added, the previous CA can go. List the CAs that the tunnel's installs use, including stopped installs, and have an Owner compare that list with **Certificates**. The one missing from your list is the old CA. An install still relying on it would fail requests at once after revocation. This procedure is named "Revoke an unused certificate", and research preview tunnels use it from release 3.0.0.